The custom-role catalog is per organization in Claude Enterprise, whereas groups belong to the parent organization and every organization beneath it. The mismatch shows in the Admin API: `GET /v1/organizations/rbac_roles/{rbac_role_id}` returns 404 for your key when the role belongs to a different organization under the same parent.